**Isn't the unfiltered list a superset of every filtered one?**

*I always assumed filters only remove rows, so an org-wide pull should contain all project sessions.*

That assumption fails for the new projects experience. Called without `project_ids[]`, the Claude Enterprise Compliance API remote session list (`GET /v1/compliance/apps/sessions/remote`) drops two groups. The first is sessions that started before the Compliance API covered these projects for your organization, which the filter does list. The second is runs of a project's Claude Code scheduled tasks that have a session of their own.

A separate gap applies in both modes: project sessions that started before November 13, 2026 can be left out whether or not you pass `project_ids[]`.